Inside its sandbox, a Claude Managed Agents agent can call on web search, web fetch, grep, glob, edit, write, read and bash. These eight come built in, and as a set they are known as the agent toolset. Tool calls take time to run, and you may want the agent to keep working and answer you in the meantime. The feature that permits this is async tools in Claude Managed Agents.